**`stop_reason == "tool_use"` as the condition for running tools**

`stop_reason` reports why a Claude API response ended. For tools that set `eager_input_streaming`, the flag that streams input without server buffering or validation, run them only when the value is `"tool_use"`:

```python
stop_reason == "tool_use"
```

Any other stop can cut a `tool_use` block off partway through its input. A truncated input usually still parses as a valid partial object, so this comparison is the check that catches the truncation.